Access to NetSuite data is conditional for one Claude-compatible plug-in: it needs the NetSuite AI Connector Service before that data can be reached. What the plug-in bundles is a skill, identified as `netsuite-ai-connector-instructions`. The plug-in that includes this skill and carries this requirement is NetSuite AI Companion, whose purpose is guiding AI assistants that use NetSuite AI Connector.